# Code review: a setup script for a Claude API organization webhook endpoint

The submitted script registers an organization webhook endpoint, a URL that Anthropic delivers organization events to. This Claude API feature is in beta, is turned on by Anthropic for each organization, and is unavailable with HIPAA readiness enabled.

```bash
curl https://api.anthropic.com/v1/organizations/webhooks \
    -H 'Content-Type: application/json' \
    -H 'anthropic-version: 2026-10-21' \
    -H 'anthropic-beta: webhooks-2026-10-07' \
    -H "Authorization: Bearer $ANTHROPIC_API_KEY" \
    -d '{"enabled_events": [], "url": "http://example.com/anthropic-webhooks"}' \
    > /dev/null
```

**Empty event list.** `enabled_events` is required and must name at least one event type.

**Wrong scheme.** The required `url` parameter is an HTTPS URL, and this one begins with `http://`.

**Discarded response.** The call returns a `BetaNewOrganizationWebhookEndpoint` object with `id`, `url`, `name`, `description`, `enabled_events`, `state`, `disabled_reason`, `signing_secret`, `created_at` and `updated_at`, the last two in RFC 3339 format. Sending it to `/dev/null` throws away `signing_secret`, the `whsec_` value that Anthropic signs deliveries with. No read returns that secret, so replacing it would mean regenerating it.

**No label (optional).** Omitting `name` and `description` is valid, and each then comes back as an empty string. A short `name` makes the endpoint easier to recognize.

The revised version keeps the headers, fixes the body and lets the response print so that the secret can be stored:

```bash
curl https://api.anthropic.com/v1/organizations/webhooks \
    -H 'Content-Type: application/json' \
    -H 'anthropic-version: 2026-10-21' \
    -H 'anthropic-beta: webhooks-2026-10-07' \
    -H "Authorization: Bearer $ANTHROPIC_API_KEY" \
    -d '{
          "enabled_events": [
            "user_profile.enforcement_action_opened",
            "user_profile.enforcement_action_resolved"
          ],
          "url": "https://example.com/anthropic-webhooks",
          "name": "Enforcement actions"
        }'
```